Principals in your own AWS account carry out Anthropic's work in Amazon S3 and AWS KMS when you use customer-owned storage for Enterprise Frontier Safeguards, a beta feature. Those principals are the setup's roles, located in the account that holds the bucket. Anthropic reaches them with `sts:AssumeRole` and `sts:SetSourceIdentity`, and the setup files allow its callers nothing beyond that. The callers are IAM roles in Anthropic's AWS account whose names start with `anthropic-storage-broker-` or `anthropic-review-broker-`.